**I want Claude Code to fall back to an older release of my plugin for people my latest release doesn't support. How does it find old releases? I never tagged any.**

Claude Code finds them through git tags, so you need to add some. For a marketplace entry with a `github`, `url`, `git-subdir`, or relative-path source, tag each release: set `version` in `plugin.json`, then create and push a tag in the repository that hosts the plugin. From the plugin directory, run:

```bash
claude plugin tag --push
```

To tag a past release, check out its commit first and then tag it. Users whose Claude Code version is outside your newest release's `engines` range need Claude Code v2.1.323 or later to receive the earlier release.